**A spawn script that forgets one variable**

Consider a self-hosted Claude Managed Agents (beta) deployment whose spawn script passes the session, work and environment IDs into each container but omits `ANTHROPIC_WORK_SECRET`. If the session attaches memory stores and the SDK worker has memory support enabled, the work item fails outright; the agent is not started memory-less. The worker logs `the work item carried no sessions token` (`ErrSessionMemoryNoToken` in Go), a message that can also mean memory on self-hosted sandboxes isn't enabled for the organization. What is missing is the work item's per-session `secret`.